Fetching a long list from the Claude API takes several requests, because a list endpoint returns one page at a time in its `data` array. On the many endpoints that use page cursors, a client reads the cursor in the `next_page` response field and sends it back as the `page` query parameter, treating the value as opaque. The loop ends when `next_page` is `null`. To cap how many items arrive in each page, set the `limit` query parameter.